**VM user data and instance metadata on Claude Code runners**

User data and instance metadata are the wrong places for the secret that an on-demand self-hosted Claude Code runner starts with. When such runners run on VMs behind the self-hosted Agent Proxy, which is in public beta, keep the secret out of both and deliver it through your platform's secret delivery. Also inspect the VM's user data to confirm that it doesn't contain a secret.